Every night an online furniture shop wants fresh descriptions for thousands of products, submitted as one bulk job. The developer also wants a script that lists the available models and pulls spending figures for a dashboard. The shop calls Claude through Claude Models on Google Cloud (Google managed), the offering that Google operates in Agent Platform.

Five Claude API endpoints are unsupported on this offering: the Message Batches API, Models API, Admin API, Compliance API, and Usage and Cost API. The bulk job can't use Message Batches, the model list can't come from the Models API, and the dashboard can't read the Usage and Cost API.

The Messages API is supported, so descriptions can be generated through it. To see which models a region offers, the developer searches "Claude" in Model Garden. Google Cloud issues the invoices, and prices appear on its Generative AI pricing page.